**`environment.yml` and `deployments/` as false matches**

`environment.yml` is conda's file name, and `deployments/` is a folder name that Kubernetes projects use. Both also fit the patterns that the Anthropic CLI's `ant apply` (2.18.0 or later) looks for when it walks a directory in search of Claude Managed Agents resources. Claude Code plugins share these names as well. Any of the three can therefore be mistaken for an environment, a deployment or another resource and applied. Naming specific files on the command line avoids the walk that picks them up.